**Placing a single cache breakpoint in the Claude Messages API**

A cache breakpoint is a block marked with `cache_control`, and cache writes in Claude prompt caching occur only at that block. One breakpoint at the end of the static content is sufficient in most cases. It belongs on the last block that stays identical across requests, so every later request reads the same entry. This Python `system` value marks a stable block:

```python
system=[
    {
        "type": "text",
        "text": "You are a helpful research assistant.",
        "cache_control": {"type": "ephemeral"},
    },
]
```

Marking a block that varies per request, such as a timestamp, is safe but writes a fresh entry every time and never hits.